**Exercises: label the lever, tag the diff**

Each case comes from a measured latency search, in which many changes (levers) to a Claude API workload are compared on an eval and summarized in an options table. Give the table entry and the tag for the diff.

1. The workload already uses prompt caching in its current setup, the baseline, so the search skipped it.
2. A paid lever would exceed the per-task cost limit that the user named.
3. The same lever exceeds the limit, but the user never named one and the default applied.
4. A change ran on the eval and its status is "can't tell".
5. A change has the status "kept" but has not yet met the eval.

**Answers**

1. The status is "not tried", with the reason "already in the baseline". A reason is mandatory. The others are doesn't apply here, not available, not asked for, small expected gain, above your cost limit, out of budget, and needs an eval.
2. The entry reads "not tried: above your cost limit" and states the price. Like any not-tried change, its diff is tagged *proposed*.
3. The status, reason, price and *proposed* tag match case 2. Because the limit is the default, the entry adds that no extra cost was agreed.
4. The tag is *measured*. Kept, dropped and can't-tell changes all earn it by meeting the eval, even when the outcome is inconclusive.
5. The tag is *quality not checked*, and it becomes *measured* once the change has met the eval.